**Is counting Activity Feed entries a reliable way to reconcile what my Claude tagging job changed?**

Mostly, with one gap. Every Admin API project tag request (beta) that changes something adds one activity to your organization's Compliance API Activity Feed. Setting or removing tags produces the `type` `claude_project_tags_updated`, and adding a value to a tag key's list produces `claude_project_tag_key_values_updated`.

The gap involves `503` errors. A request can return a `503` error and still have made its change, and the feed might then hold no activity for it. For those requests, read the project's tags back with Get Project Tags rather than treating a missing activity as proof that nothing happened.